**Output tokens that exceed the visible note**

When a developer compares the short note shown before a tool call with the usage figures in a Claude API response, the visible text won't account for all of the note's tokens. On supported models such as `claude-sonnet-5-6`, `usage.output_tokens` includes the complete note, while the application sees only its summary. The `thinking_tokens` count excludes the note entirely. This is how progress updates (beta) are counted.